While reviewing an open-source proof checker, an engineer notices that it stops launching votes early even on the strongest model, and guesses this is a way to save money. The project is math-olympiad, a Claude Code plugin in the anthropics/claude-plugins-official repository.

The mechanism is the pigeonhole exit, which stops voting when the outcome is decided. `model_tier_defaults.md` keeps it at all tiers (Haiku, Sonnet and Opus) and says cost is not the reason. The condition is:

```
inflight >= confirm_needed + refute_needed - 1
```

Once it holds, the remaining votes carry no information however they land, so launching them anyway is, in the file's words, "pure latency." With Sonnet's thresholds of 4 confirms and 2 refutes the right side is 5; with Haiku's 5 and 3 it is 7.